**Q: All my app needs to know is when we've joined a Zoom meeting, when it ends, or when it fails. It looks like `onMeetingStatusChanged` covers that. Am I reading it right?**

You are. In the Zoom Meeting SDK's `IMeetingServiceEvent` interface, that callback fires when the meeting status changes: joined, ended, failed and so on.

```cpp
void onMeetingStatusChanged(MeetingStatus status, int iResult) override;
```

The Windows Meeting SDK guide in the partner-built Zoom plugin, in Anthropic's `knowledge-work-plugins` repository, notes that most apps only care about this method. Its sample implementation switches on `status` values such as `MEETING_STATUS_INMEETING`, `MEETING_STATUS_ENDED` and `MEETING_STATUS_FAILED`. The interface's other required methods still need implementations.